**Looking ahead and looking back on a schedule**

What moved, what closed and what slipped: an end-of-week recap of these comes from the Friday preset in Anthropic's small-business plugin. For the start of the week, an owner can instead get a full, forward-looking report on what's coming and what needs attention, which is the Monday preset. Each preset fixes both the timing and the shape of the output, and both belong to the schedulable snapshot skill named business-pulse.